The Nutrient DWS extension for Claude Desktop handles files locally at both ends of a job. For input, it reads files from a sandbox directory, which is a folder that the user selects. For output, it writes the processed results back to local output paths. This is how the extension's Claude marketplace listing describes where its documents come from and where the finished results go.